Some operational details fit nowhere else in a trial protocol: how biospecimens are handled, what an imaging core lab does, which assessments are centralized, or what special equipment and facilities a site needs (for example, "Sites must have capability for 24-hour monitoring for first infusion"). Where emergencies are relevant, a protocol also needs 24/7 study team contacts, emergency unblinding and handling of intervention-related medical emergencies. Anthropic's clinical-trial-protocol skill, which produces preliminary protocols, gathers these items in Section 10.13 Additional Considerations.